**Q: I thought text editor tool versions were interchangeable, so I left `text_editor_20250124` alone when I pointed our Claude Opus 4.1 coding assistant at Claude Opus 5.6. Was that wrong?**

Yes, the version matters. The only text editor tool version that Claude Opus 5.6 accepts is `text_editor_20250728`, and you declare it under a different name, `str_replace_based_edit_tool`. Both fields of the tool entry change, as this Python example shows:

```python
# Before
tools = [{"type": "text_editor_20250124", "name": "str_replace_editor"}]

# After
tools = [{"type": "text_editor_20250728", "name": "str_replace_based_edit_tool"}]
```

One more edit goes with it. Search your coding assistant for anything that uses the `undo_edit` command and remove that code as part of the migration from Claude Opus 4.1.